`Options` (TypeScript) and `ClaudeAgentOptions` (Python) are the types of the options object in the Claude Agent SDK. Passing one to `query()` configures the session that the call starts. No field on the object is required, so it can hold only the values that matter for a given agent, as in this Python example:

```python
options = ClaudeAgentOptions(
    model="claude-sonnet-5",
    max_turns=8,
)
```

The object then goes to `query()` as `options=options`.